A field-service app for wind-turbine technicians talks to Claude over a shaky link. Its error handler recognizes only API failures, so the agent crashes whenever the connection cuts out halfway through a reply.

With the streaming beta tool runner in the Claude TypeScript SDK (the helper that executes tool calls), two failures are not instances of `Anthropic.APIError`: a connection dropped mid-stream, and tool-input JSON that cannot be parsed. Both call for re-issuing the turn, while API errors get rethrown. Below, `runner` was declared with `let` from `client.beta.messages.toolRunner` with `stream: true`.

```typescript
for (let attempt = 0; ; attempt++) {
  try {
    for await (const messageStream of runner) {
      await messageStream.finalMessage();
      attempt = 0;
    }
    break;
  } catch (err) {
    if (err instanceof Anthropic.APIError || attempt >= 2) throw err;
    runner = client.beta.messages.toolRunner({ ...runner.params });
  }
}
```

The sketch shows error handling only; a full loop also checks each turn's `stop_reason`.